**"Not available for HIPAA-configured organizations": reading the message**

This message arrives in a `400` response from the Claude API, with error type `invalid_request_error`. It tells a HIPAA-enabled organization that the request includes features that aren't eligible under HIPAA readiness. The names after the colon are the features that the API refused:

```json
{
  "type": "error",
  "error": {
    "type": "invalid_request_error",
    "message": "The requested features are not available for HIPAA-configured organizations: code_execution."
  }
}
```

Here the refused feature is `code_execution`. Take the named features out and retry. A workload that needs them and doesn't require HIPAA readiness belongs in a separate organization. The absence of this error doesn't prove coverage.